Reviewing what an agent's environment must support, a platform administrator asks how slides get made when no presentation app is running. The pptx-author skill in Anthropic's financial-services repository, which produces .pptx files for headless managed-agent sessions, gives a direct method: Claude is told to write a short Python script and run it with Bash. The script uses the `python-pptx` library, and the skill's example begins with these imports:

```python
from pptx import Presentation
from pptx.util import Inches, Pt
```

The rest of the script adds slides, fills in titles, tables, charts or text boxes, and saves the result as a file under `./out/`. Python, Bash and `python-pptx` are therefore the pieces that build the deck.